**Removing secrets or personal data from a Claude conversation**

Removal of a secret or personal data takes priority over keeping thinking valid on Claude API models with preserved thinking, such as Claude Opus 5.6 and Claude Sonnet 5.6. Delete the text from the message that holds it, then from each message and summary that repeats it. A compaction block, the summary that the API returns from on-demand compaction, is handled as a whole. If it contains the text, delete that block and start from a summary you write yourself.